Before a furniture retailer connects Claude to its payment provider, the company's systems administrator wants an inventory. He asks how many operations the connection offers and which kinds of records they reach.

For the Razorpay plugin for Claude, the marketplace listing gives the answer as a list of 24 tools. Every tool name begins with `fetch_`, as in `fetch_payment`, `fetch_all_orders` and `fetch_settlement_recon_details`. The tools cover seven kinds of Razorpay merchant data: payments, orders, payment links, QR codes, refunds, settlements and payouts.

The count breaks down into three payment tools, three order tools, two payment link tools, five QR code tools, four refund tools, five settlement tools and two payout tools. The administrator can record those seven groups, which add up to 24, as the plugin's listed set of tools.